**`"drop_block"` has an exit**

`"drop_block"` tells the Claude API to discard thinking blocks that fail the prefix check, via `thinking.block_binding.prefix_mismatch_behavior` and the beta header `thinking-binding-controls-2026-08-01`. It isn't a permanent commitment for a conversation on a model with preserved thinking, such as `claude-fable-5-1`. Remove from the history the blocks it has been dropping, and keep the thinking Claude produced since then. Provided nothing else has changed, the conversation will then pass with `"error"`, and you can stop sending `"drop_block"`.